**Q: What do gohighlevel and google-analytics-4 do in Windsor.ai for CRM & Pipeline?**

They are two analysis skills in that Claude plugin, and each works through Windsor.ai. The `gohighlevel` skill analyzes data from the GoHighLevel CRM, such as contacts, opportunities, pipeline stages, deal value, appointments and campaigns. The `google-analytics-4` skill analyzes Google Analytics 4 (GA4) data for a website or app, such as sessions, users, new users, engagement and conversions/key events. A question about appointments in a GoHighLevel account fits the first skill, and a question about new users on a site fits the second.